A solo agent and a coordinator with several workers can both get mid-turn strategic guidance from another model in Claude Managed Agents (beta), since that guidance does not depend on having a roster of subagents. In either setup the guiding model is kept out of the agent lists: it never appears in `subagents.predefined_agents` or in `workflows.predefined_agents`. It is configured in one spot, the `advisor` member of the agent's `multiagent` block:

```json
"advisor": {"type": "enabled", "model": "claude-opus-5-6"}
```